# How to let Claude Desktop exchange files with managed MCP servers

These steps are for administrators who deploy Claude Desktop managed configuration and want files to move between Claude and the organization's managed MCP servers.

**1. Turn on the directions that you need.** Version 19.28495.1 (2026-12-15, also covering 19.28495.0) added two boolean MDM keys: `mcpFileUploadsEnabled` allows uploads to managed MCP servers, and `mcpFileDownloadsEnabled` allows downloads from them. For non-MDM or Bootstrap configuration, both sit under `mcp`:

```json
{
  "mcp": {
    "fileUploadsEnabled": true,
    "fileDownloadsEnabled": true
  },
  "workspace": {
    "strictPluginOnlyCustomization": ["mcp"]
  }
}
```

**2. Decide on servers that users and repositories define.** The `workspace` entry above is a separate choice. The key `strictPluginOnlyCustomization` (type `enum[]`) arrived in v19.56994.1 (2026-12-22, also covering 19.56994.0), and it blocks MCP servers that come from users' and repositories' Claude Code files.

**3. Tell users about the prompts.** Since v19.56994.1, Claude asks once per server before the first file that it sends, and once before the first file that it saves. A scheduled task moves no files until a user has approved.

**4. Check the timeout.** Version 19.56994.1 also changed what happens when `mcpToolTimeoutSec` is unset. For calls in the Claude tab to servers that exchange files, the user's approval and the file transfers stopped counting toward the 180 seconds. The server itself still has 180 seconds to answer, and the call as a whole can run for up to an hour.